A game studio's monitoring team wrote an alert that fires when employees send Claude chat messages for an afternoon but no "chat was opened" events arrive. The alert assumes the ingestion pipeline has dropped records, and it pages someone weekly.

The heuristic is unsound for the Activity Feed of the Claude Compliance API, because activity volume does not measure completeness. The `claude_*_viewed` activity types, `claude_chat_viewed` among them, depend on how each app loads its content. A stretch of time can contain chat messages and zero `claude_chat_viewed` activities, and that pattern alone is no evidence of lost data.

The team should remove the volume alert and trust two other things. The first is the paginated traversal itself, continued until `has_more` is `false`. The second is an overlap or reconciliation pass over its polling windows, with repeated records deduplicated on the activity `id`.